An organization may already define `CLAUDE_STREAM_IDLE_TIMEOUT_MS` in Claude Code's managed settings and then find that sessions started by Claude Desktop on 3P follow a different timeout. For those app-started sessions, a Claude Desktop managed-configuration key wins whenever it is set. That key applies to the Gateway provider only, is measured in seconds, appears in the app as "Stream idle timeout", and is named `inferenceStreamIdleTimeoutSec`.